**Our contractor says any Claude account can call the Usage and Cost Analytics API with some key. True?**

It isn't. Individual accounts have no credential for the Usage and Cost Analytics API at all. Organizations can have one, but no single credential type applies everywhere: which one you need depends on the organization type and on the platform you use to reach Claude. Establish those two things before anyone writes a reporting script.

If it turns out you have no access, you can still build a cost profile of the application. It will be an estimate made by reading the code that builds your requests, rather than a measurement pulled from reports.